In the summer of 2024, the owner of a mid-sized furniture retailer wanted an AI model that knew her catalog terms and handled one narrow job well, and she did not want to pay for the largest model available. On July 10, 2024, Anthropic announced an option aimed at that kind of need: customers could fine-tune Claude 3 Haiku in Amazon Bedrock. Fine-tuning means training a customized version of a model on your own examples. Anthropic said the purpose was to customize the model's knowledge and capabilities for a business, making it more effective for specialized tasks. At the time, Anthropic described Claude 3 Haiku as its fastest and most cost-effective model. The feature launched in preview, so she had to request access before using it. An update dated November 1, 2024, later said it was generally available.